**Hey all! My agent loop hit `thread_already_continued` today, and last week I saw `thread_continue_in_flight`. Do these each need their own fix?**

One recovery covers both, along with `thread_not_found`. When a continue request on a Claude message thread (beta, Messages API) fails with any of those three codes in `error.details.error_code`, replay: send `system`, your full history and the new messages in a new create request. In Python:

```python
reply = client.beta.messages.create(
    model="claude-opus-5-6", max_tokens=16000, cache_control={"type": "ephemeral"},
    system=SYSTEM,
    messages=history + new_messages,
    thread={"type": "create"},
    betas=["message-threads-2026-08-12"],
)
```

Two cases go another way: `thread_unsupported_request`, and `thread_not_found` immediately after a replayed reply, both mean continuing without `thread`. Re-raise every other error.